**Which Claude Code install method stays current by itself?**

To have Claude Code remain on the newest version with no manual upgrades, choose the native install. Installations made that way fetch updates in the background on their own, and this is also the method Anthropic marks as recommended. Homebrew and WinGet installations of Claude Code behave differently: neither auto-updates, so each needs its upgrade command run to receive the latest features and security fixes.